Both command-line tests of the new Claude Code login service passed, yet Helen, who administers Okta for a university lab, doesn't know whether a person in a browser can get all the way through.

The third verification check for Claude apps gateway covers that leg. Helen takes `verification_uri_complete` from the response to `POST /oauth/device_authorization`, opens it in a browser, and confirms the code. She should be redirected to the sign-in page of the identity provider (IdP), and after signing in, land back on the gateway with a signed-in confirmation.

Two failures have different causes:

- **The browser never reaches the IdP.** She checks that the IdP's redirect URI matches `https://<gateway>/oauth/callback` exactly.
- **The browser reaches the IdP but bounces back with an error.** She reads the gateway's audit log for the reason, such as `email domain not allowed`.